**Separating price movement from quantity movement in TRES Finance**

A change in a holding's value can come from the price moving or from the quantity moving, and price impact analysis tells the two apart. Related jobs include spotting unexpected changes in balances, monitoring them daily, and giving a board a report that has a built-in comparison. The tres-report-advisor catalog, part of the TRES Finance plugin for Claude Code, assigns all four of these tasks to the same TRES Finance export, which is named Balance Trends.